The cache hit multiplier in Claude API pricing sets the price of reading a prompt prefix from the prompt cache as a fraction of a model's base input price, and it differs by model. Claude Fable 5.2, Claude Mythos 5.2, Claude Fable 5.1 and Claude Mythos 5.1 use 0.025x. Claude Opus 5.6, Claude Opus 5.5, Claude Sonnet 5.6 and Claude Sonnet 5.5 use 0.05x. Every other Claude model uses the standard multiplier of 0.1x.